**Q: As an admin on Claude Enterprise, can I see a plugin's scan result and install preference from the API?**

Yes. The example response of the Get Plugin endpoint, `GET /v1/organizations/plugins/{plugin_id}`, contains both (excerpt):

```json
{
  "content_scan": {
    "assessment": "warn",
    "reason": "credential_exposure",
    "status": "completed"
  },
  "reach": "contained",
  "organization_installation_preference": "auto_install",
  "organization_installation_preference_inherited": true
}
```

The `content_scan` object holds three fields: `status`, `assessment` and `reason`. In this case a `completed` scan came with a `warn` assessment and the reason `credential_exposure`, so read `assessment` as well as `status`. Alongside it are `reach`, `organization_installation_preference` and the boolean `organization_installation_preference_inherited`. The values shown are examples, not a full list. Organizations with HIPAA readiness enabled and Claude Platform (Claude Console) organizations have no access to the Plugins API.